### Symptoms of an under-built Managed Agents tool client

A Claude Managed Agents client written in Python may show several symptoms. It fails to recover after the stream drops or the process restarts. It halts when a custom tool errors or when `client.beta.sessions.events.send` fails. It executes a tool even though an interrupt closed the call before the tool started, for instance while someone was still approving it. All of these are known gaps of the simple streaming loop, the one that reads `client.beta.sessions.events.stream(session.id)` once and dispatches with `match event.type` and `match event.evaluated_permission`.